**Q: Can I click through the whole `/claude-api build-eval` interview without typing anything?**

Not quite all of it. Most decisions in this `claude-api` skill command arrive as multiple-choice questions, but two sign-offs are always required: the eval's inputs and its grading method. At each one the interview states what it is proposing, asks for approval and pauses until it gets a clear yes from you.

Saying nothing is not treated as approval, and the assistant's own judgment that the proposal looks fine doesn't substitute for yours. These two pauses are the only places where the interview waits for an answer in prose and not a click, so plan to read the proposed cases and the proposed grading and reply in words.